`uprof_011CZkZCu8hGbp5mYRQgUmz9` is an example of a user profile ID on Claude Platform. A user profile stands for one end customer of your platform, and you send its ID on every Claude request you make for that customer. With the ID attached, Anthropic can separate that customer's traffic from your own traffic and from your other customers' traffic. As a result, a restriction or a ban can be applied to that one user profile.